**Q: I assumed Anthropic's pre-built Agent Skills and my uploaded ones need separate Claude API calls. Can my valuation Skill use the Excel one directly?**

One Messages request can hold both kinds. List them together in `container`, marking each with `"type": "anthropic"` or `"type": "custom"`, and enable the code execution tool. This Python example pairs the Excel Skill (`xlsx`) with a custom DCF (discounted cash flow) analysis Skill to build a financial model:

```python
client = anthropic.Anthropic()

dcf_skill_id = "skill_01AbCdEfGhIjKlMnOpQrStUv"

response = client.messages.create(
    model="claude-opus-5-6",
    max_tokens=4096,
    container={
        "skills": [
            {"type": "anthropic", "skill_id": "xlsx", "version": "latest"},
            {"type": "custom", "skill_id": dcf_skill_id, "version": "latest"},
        ]
    },
    messages=[
        {
            "role": "user",
            "content": "Build a DCF valuation model for a SaaS company",
        }
    ],
    tools=[{"type": "code_execution_20250825", "name": "code_execution"}],
)
```

The `dcf_skill_id` value comes from the response that created the Skill.